The `daily-production-report` skill in the Claude for Manufacturing plugin computes availability against planned production time. A wrong shift boundary therefore makes every OEE (overall equipment effectiveness) figure wrong. The plugin's `time-config.md` file points out that OEE is the number everyone in operations knows by heart, so one wrong figure destroys trust in the whole report.